An insurance-quote collector's developer wants the browsing actions to load late, and first flips the setting once at the top of the browser declaration. Rejected. The second attempt defers some actions but not others. Rejected again.

On `browser_toolset_20260801`, the browser use tool's entry in `tools`, the `defer_loading` field does not belong on the entry itself. It is set for each member tool inside `configs`, and every enabled member has to end up with the same value. A mix, such as `true` for `navigate` and `false` for `read_page`, makes the Claude API return `invalid_request_error` before Claude runs.

This excerpt shows the correct placement for two members; the same value must apply to all the other enabled members too:

```json
{
  "type": "browser_toolset_20260801",
  "configs": {
    "navigate": { "defer_loading": true },
    "read_page": { "defer_loading": true }
  }
}
```